**Decision guide for administrators rolling out Claude Code 2.1.251**

Claude Code 2.1.251 shipped on August 28, 2026. These questions help an administrator decide what to adjust or announce.

**Is the organization on a seat-based Enterprise subscription?** If so, tell members that the default model became Opus 5 in this release, in line with other premium plans.

**Do developers work behind a Claude apps gateway with spend limits?** If so, point them to `/usage`, which gained a Spend limit bar. Teams that write status line scripts could read the new `rate_limits.spend_limit` field. Both additions were meant for gateway users with spend limits.

**Do server-managed settings touch the sandbox?** Plan for an approval step if any setting does one of the following, because 2.1.251 held such settings until they were approved:

- terminates sandbox TLS
- routes sandbox traffic through your own proxy
- injects credentials
- weakens sandbox isolation

Repeat approvals became quicker to read, since the managed settings dialog listed only the settings changed since the previous approval.

**Was forced gateway login the thing keeping analytics off?** That no longer held before sign-in. The release stopped analytics from turning off ahead of sign-in merely because managed settings forced gateway login or were unreadable. Analytics remained off after a user signed in to the gateway, and they remained off through `DISABLE_TELEMETRY`. Choose `DISABLE_TELEMETRY` when analytics should also be off in the period before sign-in.